**When CLAUDE.md suits subagent instructions**

CLAUDE.md, the instruction file Claude reads at the start of every Claude Code conversation, is a good fit for subagent instructions in three cases, according to Anthropic's April 7, 2026 subagents guide. The first is when code reviews should always use read-only subagents. The second is when the project has specific research patterns Claude should follow, such as a research pass before every architecture question. The third is when behavior must be consistent across team members and sessions.